`finalMessage()` and `stream.on("text", ...)` divide the work of consuming one streaming Claude API call in the Anthropic TypeScript SDK. The `text` listener is handed each delta string, meaning each new fragment of the reply, as it arrives. `finalMessage()` resolves to the complete `Anthropic.Message` object. Both can be used on the same stream:

```typescript
const stream = client.messages.stream({
  model: "claude-opus-5-6",
  max_tokens: 64000,
  messages: [{ role: "user", content: "Explain how tides work" }],
});

stream.on("text", (delta) => process.stdout.write(delta));

const message = await stream.finalMessage();
console.log(`Tokens used: ${message.usage.output_tokens}`);
```